Suppose a secret that Terraform already delivered to a Claude Platform resource has been reissued, and the new value has to go out. With the beta `anthropics/anthropic` provider, secrets travel in write-only arguments (suffix `_wo`, Terraform 1.11 and up), each fed by a variable whose declaration includes `ephemeral = true`. Every such argument is paired with a version argument that was set along with it. Supply the reissued secret through the variable, then give that paired argument, named with the `_wo_version` suffix, a different value to have the secret sent.